`ANTHROPIC_FEDERATION_RULE_ID`, `ANTHROPIC_ORGANIZATION_ID`, `ANTHROPIC_SERVICE_ACCOUNT_ID`, `ANTHROPIC_WORKSPACE_ID`, and `ANTHROPIC_IDENTITY_TOKEN_FILE` are the five environment variables that an Idira Secure Workload Access (SWA) workload sets to call the Claude API through Workload Identity Federation with a token file. The first four hold the IDs of the federation rule, the organization, the Anthropic service account, and the workspace. The last holds `/run/swa-agent/anthropic/token`, the file where the spiffe-helper tool keeps a current JWT-SVID (the short-lived JWT carrying the workload's SPIFFE ID).